# How to test a server-side fallback integration before release

Server-side fallback is the beta Claude API feature (also in beta on Claude Models on Google Cloud, Anthropic managed) that reruns a refused request on another model. The steps below target its three documented trouble spots and both response modes.

1. **Inspect the outgoing body for `fallbacks`.** A request that never falls back may simply lack the field. The `server-side-fallback-2026-07-01` beta does nothing by itself, and only a safety classifier's refusal triggers a fallback.

2. **Provoke field errors early.** The `fallbacks` field can itself cause a request to fail. The API validates the request against every named model before the first one runs, so an ordinary prompt that is never refused still exercises this check. Confirm that each entry differs from the requested model and from the other entries after aliases resolve, and that each is a permitted fallback model for the requested model. An entry's `speed: "fast"` on a model with no fast mode returns a 400 error.

3. **Remove assumptions about the answering model.** A response can come from a model your code didn't expect. With `"default"`, Anthropic controls the routing and can change it. With a list, entries run in order and each gets one attempt.

4. **Cover each mode you ship.** The feature runs with streaming and without it. Compare your parser with Anthropic's description of what a response holds after a fallback in that mode.

5. **Add a second turn.** Anthropic also specifies what to send back on the turn after a fallback, so check your conversation code against that guidance. With message threads, send `fallbacks` on every request or on none.